Deciding whether a pending tool execution may run and reporting what a custom tool produced are separate actions in a Claude Managed Agents session on Amazon Bedrock (beta), and the Send Events response gives each its own type in `data`. When the client has supplied the outcome of a custom tool execution, the entry is a `BetaManagedAgentsBedrockUserCustomToolResultEvent`. When it has approved or denied a tool execution that was waiting, the entry is a `BetaManagedAgentsBedrockUserToolConfirmationEvent`.